`appid` is the claim in which a v1.0 Microsoft Entra token carries the client ID; such a token does not use `azp` for it. The name matters for Workload Identity Federation with the Claude API, because an Anthropic federation rule (the set of claim matches a token must satisfy to be exchanged) never passes when it matches on a claim absent from the token. A rule written against `azp` therefore rejects v1.0 tokens.